Leila, a QA engineer, deployed her team's MCP server to Cloudflare Workers and opened the bare domain in her browser. It answered "Not found". She is about to file a bug saying that the deployment failed.

That reply is expected for a server built from the Workers scaffold in the `build-mcp-server` skill of Anthropic's mcp-server-dev plugin. The Worker's default export has a `fetch(request, env, ctx)` handler that checks the path. Requests for `/mcp` are passed to `MyMCP.serve("/mcp").fetch(request, env, ctx)`, where `MyMCP` is the class that extends Cloudflare's `McpAgent` wrapper. Every other path gets a 404 with the text "Not found".

```typescript
export default {
  fetch(request: Request, env: Env, ctx: ExecutionContext) {
    const url = new URL(request.url);
    if (url.pathname === "/mcp") {
      return MyMCP.serve("/mcp").fetch(request, env, ctx);
    }
    return new Response("Not found", { status: 404 });
  },
};
```

Leila should aim her tests at the `/mcp` path.